**I'm new to this and building an agent that reacts to incoming email over MCP. People keep telling me I need exactly-once, strictly ordered delivery. Do I?**

Probably not. SEP-3415, which defines the MCP Events extension (created 2026-10-05, status Final), says that eventual consistency with deduplication is sufficient for most agent use cases, and reacting to new emails is one of its examples, along with triaging alerts and responding to messages. Deduplication here means your client recognizes repeat deliveries of the same upstream event by its `eventId` and collapses them. "Most" is not "all": if your case needs something stronger, a server can implement that guarantee itself, since the extension doesn't mandate it.